**Weird one: my Claude Code background agents go through the company proxy on some days and ignore it on others. I export `HTTPS_PROXY` in the terminal I dispatch from every time. What's going on?**

The terminal you dispatch from isn't necessarily the one that counts. Claude Code hosts background agents in a supervisor, a single process that all your terminals share, and it inherits its environment from whichever shell starts it first.

If the shell with your export happened to cold-start the supervisor, the variable reaches the background agents. If a different shell got there first, it doesn't, and the failure is silent. CA path and mTLS (client certificate) variables exported only in a shell behave the same way. Move them into the `env` block of `~/.claude/settings.json` or into managed settings.